**Tying a Claude API request to usage reports and keys**

*I've got `anthropic-workspace-id` in my logs. What can I join it against? And won't default workspace traffic just show up as null in reports?*

That ID tells you which workspace the request counted toward for usage, cost and rate limits. Two fields match it directly. One is `workspace_id` in Usage and Cost Analytics API rows. The other is `scope` on Developer API keys in the Admin API, which holds the ID of the workspace a key is scoped to.

Both fields carry the same `wrkspc_` ID for the default workspace, so those joins work there as well. The `null` you remember comes from the legacy Usage and Cost API, whose reports show `null` as the default workspace's `workspace_id`.